After every reply, Tomás's tutoring bot updates a little fullness meter for the student's session. The meter only has to be roughly right, and he would rather it not trigger extra network calls each time. His workaround so far divides character counts by a guessed constant.

The TypeScript Agent SDK has a mode made for this, available in v0.3.257 or later. Passing `{ detail: 'summary' }` to `getContextUsage()` makes Claude Code answer from the last response's usage and local estimates. No token-count requests go out. The trade-off is that the per-category numbers are approximate. Leaving the argument off gives the default `'full'` mode, which counts each category with token-counting API requests.

```typescript
// q is the Query object that query() returned
const usage = await q.getContextUsage({ detail: "summary" });
console.log(`${usage.percentage}% used`);
```